**Getting a session's history out of the database**

Neither waiting nor archiving takes a session's history out of the database behind a self-hosted Claude Managed Agents server, since age triggers no removal. An explicit request does. That request can be turned down while the session is still running. Once it succeeds, the session and its history are gone from the database, and the session's ID is the piece that the server retains. The request in question is a session delete through the API.